An office administrator at an architecture studio, Hannelore, is browsing Claude's connector directory for tools her colleagues could use without each approving access by hand. A vendor's email described its product with a technical term for organization-managed sign-in, but the directory shows a different word on some listings, and she wonders whether the two are related.

They are two names for one feature. Enterprise Managed Auth (EMA) lets an organization connect its users to an MCP server without individual OAuth consent screens, and Claude calls this feature auto-connect. In the connector directory, listings marked as supporting it carry the label **Auto-connect**, so that is the word Hannelore should scan for. The feature is available on Claude Team and Enterprise plans, and Anthropic marks only Verified listings as supporting it.